A developer at a logistics firm is writing one reusable check that looks at how each tool of an agent is permitted to run. He worries that custom tools, tools from outside servers and the agent toolset each describe permissions in their own format, which would mean separate logic for each.

In the Anthropic Terraform provider (public beta), the `anthropic_beta_bedrock_agent` data source reads a Managed Agents agent on Amazon Bedrock, and a tool's `permission_policy` has three read-only nested attributes: `always_allow`, `always_ask` and `auto`. The same three appear under each of these paths:

```
tools.agent_toolset_20260401.default_config.permission_policy
tools.custom.permission_policy
tools.mcp_toolset.configs.permission_policy
tools.mcp_toolset.default_config.permission_policy
```

His check can therefore look for the same three names in all four places. One case needs care: a custom tool's policy can be absent when none was set, which means `always_allow`.